After a merger, an advisory practice has two portfolio platforms linked, and a partner worries that a review might blend their numbers. The portfolio-rebalance-review skill in Anthropic's Claude for Financial Advisors plugin forbids that. When more than one connected tool could supply a household's holdings and performance, most often two portfolio platforms, it follows the Ask-Once, Then Route Convention in a fixed order.

Claude first says which platform it will look in and that a question is coming. It runs one household or entity search in that platform only, nothing that returns holdings or performance. It then asks the advisor once which platform is the book of record for this household, and pulls only from that one for the rest of the review. The skill bars searching the second platform before the advisor answers, guessing, and merging both.